A handler that compares the outer `type` field of a Claude Managed Agents (beta) webhook with `session.status_idled` will never match, because that field holds `"event"`. Likewise, the outer `id` (`whe_...`), found next to `created_at`, is the event's identifier and not the resource's. Every payload nests the details one level down, along with `organization_id` and `workspace_id`. The resource's ID, such as `sesn_...`, is `data.id`, and the event type to branch on is `data.type`. In the Python SDK:

```python
if event.data.type == "session.status_idled":
    session = client.beta.sessions.retrieve(event.data.id)
```